One SSE stream carried both the elicitation request and, at the end, the tool call result in the older Model Context Protocol (MCP) workflow, while the client's answer to the elicitation traveled as its own separate request. The stream was opened by whichever server instance had received the client's tool call and needed more information to make progress. This was the sequence in use before Multi Round-Trip Requests, as recounted in SEP-2322, the proposal created on 2026-02-03.